# `additionalContext` in a Claude Code `SubagentStart` hook

`additionalContext` is a string that a `SubagentStart` hook can return inside `hookSpecificOutput`. Claude Code adds it to the subagent's context at the start of its conversation, before its first prompt. Injecting context is within the hook's power, but blocking is not: a `SubagentStart` hook can't prevent the subagent from being created.

```json
{
  "hookSpecificOutput": {
    "hookEventName": "SubagentStart",
    "additionalContext": "Follow security guidelines for this task"
  }
}
```